**Allowlist for a feature flag around mid-session system context**

*We run several agents on different models and want to switch on our "inject context" button only where it works. What belongs on the list for Claude Managed Agents?*

Key the flag on each agent's primary model. A `system.message` event, which appends system-level context to a session in progress, is accepted on these:

- Claude Fable 5, Claude Fable 5.1 and Claude Fable 5.2
- Claude Mythos 5, Claude Mythos 5.1 and Claude Mythos 5.2
- Claude Opus 4.8 and later
- Claude Sonnet 5.5 and later
- Claude Haiku 5.5

Claude Sonnet 5 is not on the list. On an unsupported primary model, the event is rejected with the validation error `model_does_not_support_mid_conversation_system`.